Every time Ingrid asks her Claude Agent SDK agent to audit code, she pastes the same checklist of vulnerabilities into the prompt. She would like the agent to pick up that checklist itself when an audit is requested.

An Agent Skill does this. A skill is a directory holding a `SKILL.md` file, made of YAML frontmatter followed by Markdown content. She creates it on disk, since the SDK has no programmatic API for registering skills. At `.claude/skills/security-check/SKILL.md` she writes:

```markdown
---
name: security-check
description: Run a security vulnerability scan
---

Analyze the codebase for security vulnerabilities including:
- SQL injection risks
- XSS vulnerabilities
- Exposed credentials
- Insecure configurations
```

The `description` field determines when Claude invokes the skill, so it should state the job clearly. Ingrid can also run the skill directly by sending `/security-check` as the prompt.